Jonas maintains a deployment plugin that drops a value typed by the user straight into a shell command string. Users who updated in July 2026 reported that the command was being refused.

His plugin is for Claude Code, and it wrote `${user_config.*}` placeholders, which stand for plugin option values, into shell-form commands. As a shell-injection fix, Claude Code 2.1.207 (July 11, 2026) began rejecting `${user_config.*}` in shell-form commands of plugin hooks, monitors and MCP headersHelper.

The replacement depends on where the command lives. A hook has two routes: switch to exec form, which passes an `args` array, or use the variable `$CLAUDE_PLUGIN_OPTION_<KEY>`, with the option's key in place of `<KEY>`. Monitors and headersHelper take a different route: the script reads the value itself, either from a config file or from the server's `env` block.